**How to create an MCP tunnel in the Claude Console and prepare a working directory**

These steps begin a local Docker Compose test of MCP tunnels on Claude Platform, a research preview feature that connects Claude to a private MCP server.

**Check the prerequisites.** The machine needs Docker, Docker Compose and outbound internet access. Your Claude Console role must be one that can manage MCP tunnels. OpenSSL 1.1.1 or later is also required. macOS and most Linux distributions ship with it, while Windows users install it themselves and put the `openssl` binary on `PATH`.

**Create the tunnel.**

1. Open `platform.claude.com/workspaces/default/resources/mcp-tunnels`.
2. Choose a workspace in the sidebar's workspace picker. A tunnel belongs to exactly one workspace.
3. Click **New tunnel** and enter a name.
4. Keep **Set up programmatic access** switched off, because this setup provisions credentials manually.

**Copy the connection values.** Open the new tunnel and find **Connection**. The **Domain** resembles `abcd1234.tunnel.anthropic.com`. The **Token** appears after you click the eye icon and has the shape `eyJ...`.

**Make the directories and export both values.** On macOS or Linux:

```bash
mkdir -p mcp-tunnel/{config,data}
cd mcp-tunnel
export TUNNEL_DOMAIN=YOUR_TUNNEL_DOMAIN_HERE
export TUNNEL_TOKEN='eyJ...'
```

In Windows PowerShell:

```powershell
New-Item -ItemType Directory -Force -Path mcp-tunnel/config, mcp-tunnel/data | Out-Null
Set-Location mcp-tunnel
$env:TUNNEL_DOMAIN = "YOUR_TUNNEL_DOMAIN_HERE"
$env:TUNNEL_TOKEN  = "eyJ..."
```

The `config` folder will hold the proxy's YAML settings, and `data` will hold the certificates and keys.